Setting up keyless sign-in for a greenhouse-monitoring product, an engineer reaches two questions: which workspaces should the rule cover, and which subject should it accept? Her GitHub Actions job declares `environment: agents-prod`.

The job runs `ant apply`, the `ant` CLI command (1.30.0 or later) that syncs Claude API resources with files, and signs in through Workload Identity Federation, where a federation rule governs the exchange of GitHub's identity token.

Enable the rule for one workspace only: the one recorded in `claude-lock.json`, the lockfile that holds resource IDs along with their organization and workspace. The token exchange then needs no workspace ID.

The subject follows from the environment. Because the job names one, the token's `sub` claim takes this form:

```text
repo:<owner>/<repo>:environment:agents-prod
```

The rule's `subject_prefix` has to match that value, with the repository's owner and name filled in.